**Whose context a shared mod method runs in**

A Claude Code mod author may find a relative path resolving against another mod's hook's working directory, or `$.prompt.submit` rejecting while the turn is waiting on that hook. This happens when another mod's hook invoked your method: your `$` calls borrow that hook's context for as long as any hook on the event has yet to return, and later calls go back to your mod's context. The rule covers methods on a namespace that your mod added in `engine.create`.